A company building an automated dependency-upgrade bot needs somewhere for its Claude agent's tools to run. The bot must install libraries and pull code, and the team has been sketching its own container with a hand-written firewall.

In the Anthropic Terraform provider (beta), the `anthropic_beta_environment` resource defines where an agent's tools run, such as an isolated cloud container. It takes a `name`, a `description` and a `config`, and it needs an organization with access to Claude Managed Agents.

```hcl
resource "anthropic_beta_environment" "sandbox" {
  name        = "upgrade-bot"
  description = "Cloud sandbox for the upgrade bot."

  config = {
    cloud = {
      networking = {
        limited = {
          allow_package_managers = true
        }
      }
    }
  }
}
```

Limited networking with `allow_package_managers = true` lets the container reach package registries and code hosts only. Those are the two kinds of destination that the upgrade bot uses.